**Q: What's the big-picture pitch for Brand24 in Claude, and where is its intelligence supposed to come from?**

The Brand24 listing claims that the app makes Claude more than an AI assistant. In the listing's words, Claude becomes "a powerful source of real-time brand, market, and competitor intelligence powered by your Brand24 projects." The claim names three kinds of intelligence (brand, market and competitor) and describes them as real-time. It also identifies the origin of that intelligence as the user's own Brand24 projects. This is how the Claude marketplace listing characterizes the Brand24 app.